A magazine editor reviewing a PDF proof expects to add marks, check the ones already there, revise a few and remove others. He wonders whether a PDF plugin for Claude handles that full range or can only add new marks.

The Nutrient PDF Editor plugin, listed in the Claude marketplace, has five tools for annotations, the marks such as highlights placed on a PDF:

- create_annotation
- read_annotations
- update_annotation
- delete_annotation
- apply_annotations

As their names show, the set covers creating, reading, updating, deleting and applying annotations, so his adding, checking, revising and removing each have a matching tool. The plugin's listing also says every edit saves straight back to the file on the user's machine without leaving the chat. He adds the plugin through "Add to Claude" on its marketplace page.